**`PostToolUseFailureHookInput` in the Python Agent SDK**

`PostToolUseFailureHookInput` is the input that a hook callback gets for `PostToolUseFailure` events, which the Python Agent SDK (`claude-agent-sdk`) calls when a tool execution fails. It names the failed tool in `tool_name`, gives the parameters that were used in `tool_input`, identifies the tool use in `tool_use_id`, and puts the error message in `error`, a `str`. Cancelling a running tool with `interrupt()` does not fire this hook.

```python
class PostToolUseFailureHookInput(BaseHookInput):
    hook_event_name: Literal["PostToolUseFailure"]
    tool_name: str
    tool_input: dict[str, Any]
    tool_use_id: str
    error: str
    is_interrupt: NotRequired[bool]
    duration_ms: NotRequired[int]
    agent_id: NotRequired[str]
    agent_type: NotRequired[str]
```